**Q: Writing an MCP client. The auth callback has `iss`. What do I check, and what if it's off?**

SEP-2468, the Final Model Context Protocol (MCP) proposal created on 2026-03-25, says clients MUST validate `iss`, the issuer parameter, in three steps:

1. Work out which issuer is expected for this authorization request.
2. Compare the received `iss` value with that expected issuer.
3. Reject the authorization response unless the two match exactly.

When validation fails, the client MUST treat the response as invalid and abort the authorization flow, so logging a warning and continuing is not allowed. Establish the expected issuer before redirecting, and use an exact simple string comparison. The current MCP specification remains the authority on requirements after the SEP was finalized.